`/goal` is a command built into Claude Code that supplies a generator/evaluator loop out of the box, meaning one party does the work and another judges it. The user sets a completion condition, and after every turn a separate fast model checks that condition until it is met. The README of anthropics/cwc-long-running-agents gives this example:

```
/goal every feature in PROGRESS.md is implemented, committed, and its tests pass
```

The command works in interactive Claude Code, with `-p`, and in Remote Control.